`tool_result` content in Claude API computer use (`computer_toolset_20260801`) varies with the member tool, meaning the individual action, that it answers. `screenshot` and `zoom` are answered with an image. `cursor_position` is answered with the coordinates as text. The remaining members, `left_click` and `type` among them, need just a short acknowledgment:

```json
[{"type": "text", "text": "OK"}]
```

Whatever the content, each member result also carries `"toolset_name": "computer"` and the matching `tool_use_id`.